**Worked example: a developer studies the review crew before installing it**

Maya wants to understand the pr-review-crew quickstart from anthropics/claude-quickstarts, where Claude agents find, prove and fix bugs in pull requests.

She begins with the claude-cookbooks notebook "Unblocking Code Review with the Claude Agent SDK", at `claude_agent_sdk/pr_review_crew/pr_review_crew.ipynb`. It goes through find, prove and fix on the demo pull request, a change to a small shop that adds a postage quote button.

Next she opens the quickstart's code. The steps, their setups and the command line are all in `pipeline.py`. To learn what each agent reads, she turns to `repo.py`, which also handles the pull request, its copies, diff and settings. The wording given to each agent is in `prompts/`, and the one-session setup is in `solo.py`.

Her third question is how well the crew performs. The measured tables live in `tables.py` and `results/`, and one command prints them:

```bash
python tables.py
```

She also finds that `tests/` contains offline tests that make no model call, and that `ci/` has the workflow along with the code it runs on GitHub.

Finally, her team asks about running each step's tools in the cloud sandbox of Claude Managed Agents. For that native build, the quickstart's README names a second claude-cookbooks notebook, "Unblocking Code Review with Claude Managed Agents", at `managed_agents/CMA_review_pull_requests.ipynb`. It implements the same steps natively on Managed Agents.